**Could someone paste a complete curl command for submitting a batch through Claude Platform on AWS? I keep finding pieces and I'm not sure how they fit.**

This command creates a Message Batch with one request to `claude-opus-5-5`:

```bash
curl https://aws-external-anthropic.$AWS_REGION.api.aws/v1/messages/batches \
    -H 'Content-Type: application/json' \
    -H 'anthropic-version: 2026-10-21' \
    --aws-sigv4 "aws:amz:$AWS_REGION:aws-external-anthropic" \
    --user "$AWS_ACCESS_KEY_ID:$AWS_SECRET_ACCESS_KEY" \
    -H "x-amz-security-token: $AWS_SESSION_TOKEN" \
    -H "anthropic-workspace-id: $ANTHROPIC_AWS_WORKSPACE_ID" \
    -d '{
          "requests": [
            {
              "custom_id": "my-custom-id-1",
              "params": {
                "max_tokens": 1024,
                "messages": [{"content": "Hello, world", "role": "user"}],
                "model": "claude-opus-5-5"
              }
            }
          ]
        }'
```

The region appears twice, in the hostname and in the SigV4 signing string. Your AWS keys and session token authenticate the call, and the last header picks the workspace. Add more entries to `requests`, up to 100,000, each with a unique `custom_id`.